**Why resending the prompt adds little**

Oluwaseun, a QA engineer, has a habit of sending the same prompt again whenever something times out. He tries it when Claude Code reports `AWS default-chain credential resolve timed out`, and the error returns.

Claude Code has already made that attempt for him. Before this error surfaces, it clears its credential cache and retries. By the time the message appears, the AWS default credential provider chain, which looks up credentials locally, has stalled on repeated attempts against a limit of 60 seconds by default.

He should look for what blocks the chain. Running `aws sts get-caller-identity` in the same shell with the same `AWS_PROFILE` shows whether the lookup also hangs outside Claude Code, in which case the profile needs fixing. Finishing any sign-in, such as `aws sso login --profile myprofile`, before starting Claude Code is the other step to take.